# `SetupHookInput` in the TypeScript Agent SDK

`SetupHookInput` is the object type that the TypeScript Agent SDK (`@anthropic-ai/claude-agent-sdk`) defines for the `Setup` hook event. On top of `BaseHookInput` it adds the literal `hook_event_name: "Setup"` and one required field, `trigger`. That field takes exactly one of two strings, `"init"` or `"maintenance"`, and the type allows no other value.

```typescript
type SetupHookInput = BaseHookInput & {
  hook_event_name: "Setup";
  trigger: "init" | "maintenance";
};
```